**Q: I generate the JWT signature for our Zoom web joins myself, and I'd like to know every way it can be rejected so I can log something useful. What should I watch for?**

Three signature-related codes appear in the Zoom Meeting SDK for Web error-code reference that comes with the Zoom plugin, a Claude plugin in Anthropic's knowledge-work-plugins repository:

- `3705` SIGNATURE_EXPIRED: the JWT signature has expired. Generate a new signature with a valid `exp`.
- `3708` ROLE_ERROR: the signature carries an incorrect role. Use role 0 for a participant or 1 for a host.
- `3712` SIGNATURE_INVALID: signature verification failed. Check the SDK secret and verify how the signature is generated.

In Client View, the `error` callback of `ZoomMtg.join` can branch on `err.errorCode`:

```javascript
switch (err.errorCode) {
  case 3712:
    console.error('Signature invalid - check SDK secret');
    break;
}
```